**An org owner told me they're about to move our Slack workspace onto a restricted runner pool. Does my Claude Tag Terraform need a matching change?**

It does. After the move, each apply of that resource fails until `environment_id` names the pool. In the `settings` of your `anthropic_beta_claude_tag_slack_workspace` resource, set `environment_id` to the pool's ID, which starts with `ccpool_`. The workspace data source of the same name returns the ID in `settings.environment_id`.

Channels follow the same rule: if a channel stores a restricted pool, its resource needs the `ccpool_` ID, which the channel data source returns. An apply that would change or clear the ID fails with `runner_pool_restricted`. The Claude Tag API is in beta, for Claude Enterprise organizations only.